**`--settings` paths that aren't regular files in Claude Code**

Claude Code's `--settings` flag rejects a path that isn't a regular file, in the same way it rejects a file over 2 MiB, where `claude` exits with code 1 at startup. A device, FIFO, or socket reports the message below, followed by the path:

```text
Error: Cannot use settings file (Not a regular file (device, FIFO, or socket))
```

A directory is also rejected and reports an `EISDIR` reason. Point the flag at a regular JSON settings file under 2 MiB.